# Glossary: terms for plugin versions in the Plugins API

These terms apply to the Plugins API, which is available to Claude Enterprise organizations and is called with an Enterprise Admin API key.

**Plugin version.** A snapshot of a plugin's files from one upload. It is immutable, so changing a plugin's files means adding another version.

**Mirrored fields.** Six fields appear on both the plugin and each version: `display_name`, `description`, `manifest_version`, `content_scan`, `components` and `reach`. On the plugin object they describe the version that members are served. On a `plugin_version` object they describe that version alone.

**`created_by`.** The uploader of the version. An upload made with an API key appears as `{ "type": "api_actor", "api_key_id": "apikey_01Nq9vN6rT2zH7uW4bX5mR8s" }`.

**`release_notes`.** Text kept as supplied with the upload and shown in the version history in claude.ai.

**`id`.** The version's identifier, such as `pluginver_01Jd5sK2nQ8wE4rT6yU1iO3p`. This value goes into `{version}` path segments and into `served_version_id`.

**`manifest_version`.** A version string such as `"1.5.0"`. It does not work as a `{version}` path value: anything without the `pluginver_` prefix returns `400`, except the literal `latest` on endpoints that accept it. A correctly prefixed value that is not a version of that plugin returns `404`.

**Version history.** The list returned by `GET /v1/organizations/plugins/{plugin_id}/versions`, sorted by `created_at` descending. Its first item is the version that the plugin's `latest_version_id` names. The `limit` parameter ranges from 1 to 1,000. The Python SDK fetches further pages as the loop needs them:

```python
client = anthropic.Anthropic()

versions = client.organization.plugins.versions.list(
    "plugin_01Hq3vX8kZcN2mB7pR4tY9wL", limit=50
)
for version in versions:
    print(f"{version.id}: {version.manifest_version}")
```